Some analytical questions are complex and call for an answer that is deterministic, traceable and consistent. One plugin in the Claude marketplace presents itself as built for that kind of question, describing itself as the enterprise data harness inside Claude. That plugin is WisdomAI, and the tagline at the top of its marketplace page reads "Trustworthy answers from your governed enterprise data."